Before launching a route-briefing assistant for a ferry operator's crews, a TypeScript developer has to decide how its configuration will come into existence: as files that live in the repository, or as code that builds it.

Claude Managed Agents supports both. The recommended route is to define agents and environments as version-controlled files and sync them with `ant apply`, a command of the `ant` CLI. The application then only starts sessions with the stored agent ID.

The second route uses SDK calls, `client.beta.agents.create` and `client.beta.environments.create` from `@anthropic-ai/sdk`. It is meant for cases where provisioning has to happen programmatically. The ferry project has no such constraint, so definition files fit. Had it needed the SDK calls, they would belong in a setup step in production. Agents are persistent, and the create call should not run in the path that serves each crew member's request.